**Q: Block shell commands in Claude tab tasks. Claude Desktop on 3P. Which setting?**

Add `"Bash"` to `disabledBuiltinTools` in your Claude Desktop configuration. In Claude Desktop on third-party platforms (3P), that entry stops Claude from running shell commands in tasks, the tool-equipped conversations that users start in the Claude tab under Unified Claude.

Check one side effect before you roll it out: the entry isn't limited to the Claude tab. It applies in Code sessions too, so Claude won't run shell commands for your users in Code either once `"Bash"` is listed. The key keeps applying when Unified Claude is on, unlike `chatTabEnabled` and `coworkTabEnabled`, which the app then ignores.